The `ce-connectors-2026-09-16` beta header is mandatory on every request to the List Connector Request Blocks endpoint of the Claude API, `GET /v1/organizations/connector_request_blocks`, which Claude Enterprise organizations use in beta. It is sent as:

```
anthropic-beta: ce-connectors-2026-09-16
```

If the header is left off, the response is `404`, exactly as if the endpoint did not exist.